**`id` on a `BetaSkill` object**

The `id` field of a `BetaSkill` object, which the Claude API's beta Create Skill endpoint (`POST /v1/skills`) returns, is a string that uniquely identifies the Skill. An example value is `skill_01JAbcdefghijklmnopqrstuvw`. The format and length of these IDs may change over time, so code that stores or validates them should not depend on the pattern or size of that example.

```json
"id": "skill_01JAbcdefghijklmnopqrstuvw"
```